**Choosing how to address a resource in the Model Context Protocol**

A developer building an MCP server has to give every exposed resource (a piece of context data offered to clients) a unique URI. Nothing restricts that developer to a closed set of schemes: custom ones are permitted at any time, as long as they follow RFC 3986. For common cases, version 2026-07-28 of the Model Context Protocol specification already supplies three standard options. Content that the client can load from the web by itself takes `https://`, content that behaves like a filesystem takes `file://`, and Git integration takes `git://`.